**A letter to a new teammate about slow Claude API tasks**

Welcome aboard. You asked why our latency work on the Claude API is split into two piles, so here is the reasoning.

The first pile holds levers such as prompt trimming, effort and model choice. They shorten the typical task (p50, the median) and its p90. None of them puts a bound on p99, the slowest tasks. That job belongs to the second pile: limits, retries and hedges.

Please resist picking from the second pile by habit. Which lever fits depends on why the slow tasks are slow, so the first step is always to find that cause in our recorded tasks.

If the answer turns out to be a limit, match its unit to the problem. A person waiting on the result calls for seconds: a task timeout in our code, plus the elapsed time shown to the model. A risk of looping calls for a limit on calls. Replies that run long call for a limit on tokens.

You will notice that we ship limits in pairs. One half is a stop, which is enforced outside the model and hidden from it. The other half is a signal, a count the model sees and nothing enforces. A stop with no signal ends the task empty-handed. A signal with no stop gives way the moment a call stalls.

One last warning about dashboards. We place each stop above what healthy tasks need, so p50 and p90 will seldom change when it goes live. That is expected. Evaluate it by looking at the worst case.